Q: For programmatic tool calling with Claude in Java, I've set up the first request. Is there anything to carry into the follow-up request besides the messages?

A: Yes, the container id. In the Claude API Java SDK, the next request passes the id taken from the earlier response's container. Programmatic tool calling is non-beta, runs on `client.messages()`, and uses the types `CodeExecutionTool20260120`, `Tool` and `ContentBlockParam`. Check the first request as well: your own tool has to list code execution as an allowed caller.

```java
// On the tool
.addAllowedCaller(Tool.AllowedCaller.CODE_EXECUTION_20260120)

// On the next request
.container(response.container().get().id())
```